Reviewing a teammate's pull request, Lars sees a call that starts a Zoom video room and wants to confirm that the settings object has the expected fields.

In the examples of the `ui-toolkit/web` skill, part of the partner-built Zoom plugin in the anthropics/knowledge-work-plugins repository, the config passed to the Zoom Video SDK UI Toolkit's `joinSession` has five fields:

```javascript
const config = {
  videoSDKJWT: "your_jwt_token",
  sessionName: "my-session",
  userName: "John Doe",
  sessionPasscode: "",
  features: ["video", "audio", "share", "chat", "users", "settings"],
};

uitoolkit.joinSession(container, config);
```

`videoSDKJWT` holds the server-generated token, `sessionName` names the session, and `userName` names the person joining. `sessionPasscode` is an empty string in both the vanilla JS and the Next.js examples. `features` lists what is enabled: video, audio, screen sharing, in-session messaging, the participant list, and settings for device selection and virtual background. Lars can check the pull request against those five names.